**"Report this invitation" for Claude artifacts**

"Report this invitation" is an option in the email Claude sends when someone invites you to an artifact (email invitations are in beta). The invitation page offers the same action as "Didn't expect this? Report this invitation." Sign in with the address the invitation was sent to before you click either one. Reporting from that address declines the invitation and blocks further invitations from the sender. The sender gets no notification that you reported them.